**The reference list produced by `visualize_citations`**

`visualize_citations`, the Claude Cookbook's Python helper for displaying Claude API citations, finishes its output with a reference list placed after the answer text. Each unique citation gets one line, made from the citation's `cited_text` (the quoted passage) and `document_title` (the title of the cited document), in the form `[1] "cited text" found in "Document Title"`. The lines are collected in `citations_list` and joined after a blank line.

```python
citations_list.append(
    f'[{citation_counter}] "{cited_text}" found in "{doc_title}"'
)

final_output = formatted_text + "\n\n" + "\n".join(citations_list)
```